Halfway through a long refactor with Claude Code on his desktop, Diego has to leave to pick up his daughter. The session holds an hour of context, and he wants to keep giving it directions from the school parking lot without starting again somewhere else.

Remote Control suits this. It lets him drive his local Claude Code session from claude.ai or the Claude mobile app, and its purpose is steering an in-progress session while away from the desk. On his phone he uses the Claude mobile app; at another computer he could use claude.ai.

A cloud session would not continue this work, because it runs tasks in a fresh sandbox cloned from GitHub. Channels, a research preview feature, do reach a local session, but they forward messages from non-Claude sources such as a CI system or a chat app. Diego simply wants to steer the session himself.